An on-call runbook for a pharmacy chain's shelf-label generator has two blanks to fill: when does a plain call to Claude give up, and when does a live feed of text give up? The service uses the Anthropic Java SDK, and nobody has configured any time limits.

The defaults differ by request type:

- A non-streaming request, which returns the full response at once, times out after 10 minutes.
- A stream that has already started fails once 5 minutes pass with no data.

The two numbers measure different things. The first applies to a non-streaming call waiting for its answer, while the second counts silence on a stream that is under way. The runbook can list 10 minutes for the label calls and 5 minutes of silence for the streamed ones. Both are defaults that a `timeout` setting can change.